Infringement-triage, in the ip-legal plugin of Anthropic's claude-for-legal repository, handles patent matters with a claim-chart first pass. The chart follows the output structure of the `fto-triage` skill (FTO stands for freedom to operate). Claude is told to cover literal infringement and DOE, meaning the doctrine of equivalents, then indirect and divided infringement, and finally the invalidity defenses to consider. The pass yields flags and does not conclude whether the patent is infringed.